**Updates replace `tools` in Claude Managed Agents**

`tools` is replaced by an update in Claude Managed Agents. If the update sends a custom tool (one that your application runs) without its `permission_policy`, the policy silently resets to the default, `always_allow`. Include the policy again each time you send `tools`:

```json
{
  "tools": [
    {
      "type": "custom",
      "name": "get_weather",
      "description": "Fetch current weather for a city.",
      "input_schema": {
        "type": "object",
        "properties": { "city": { "type": "string" } },
        "required": ["city"]
      },
      "permission_policy": { "type": "auto" }
    }
  ]
}
```